The `vuln-scan` skill belongs to the repo accompanying Anthropic's guide "Using LLMs to secure source code" (May 27, 2026) and supports the discovery step, in which models look for vulnerabilities in source code. It reads the project's `THREAT_MODEL.md`, partitions the target into focus areas, and fans out parallel review agents per area. Its output is a set of structured findings that the next steps of the find-and-fix loop consume directly.